**Q: I know moving to WSL2 fixes Claude Code's `Exec format error`, but I'm stuck on WSL1 for now. Is there any way to run it there?**

Yes: have the dynamic linker launch the binary. WSL1's loader can't handle the Claude Code native binary's changed program headers (issue #38788 in anthropics/claude-code), so you wrap the command in a shell function. Inside WSL, add this to `~/.bashrc`, changing the path if your home directory differs:

```bash
claude() {
  /lib64/ld-linux-x86-64.so.2 "$(readlink -f "$HOME/.local/bin/claude")" "$@"
}
```

Reload the file with `source ~/.bashrc`, then try `claude` again. Converting the distribution to WSL2 remains the cleanest fix whenever you're able to do it.